**Four Questions New Developers Ask About Agent Memory in Claude Managed Agents**

*My agent worked out our project conventions on Monday. Why were they gone on Tuesday?*

That is the default behavior. One Managed Agents session (a single run of an agent in its container) has no view of what the agent learned in earlier sessions. To carry knowledge forward you use a memory store, a collection of small text documents that belongs to the workspace and persists across sessions. Memory stores are in public beta under the `agent-memory-2026-07-22` header.

*Does the agent need a special tool to use the store?*

It uses the ordinary file tools. You list the store in the session's `resources[]` array, and the platform mounts it into the container as a filesystem directory. The agent then reads and writes there as it would with other files.

*How does the agent find out that the directory exists and what it holds?*

A note in the system prompt tells the agent that the mount is there. The store's `description` is also passed to the agent so that it knows what the store contains, which makes the model the reader of that field. Write it for the model, for example "Per-user preferences and project context.", and leave out remarks meant for teammates.

*I see three kinds of ID. How do they relate?*

They are three nested levels:

| ID prefix | Object | Lives inside |
| --- | --- | --- |
| `memstore_...` | Memory store | The workspace |
| `mem_...` | Memory | A store |
| `memver_...` | Memory version | A memory |

The store is what you attach to a session, a memory is one document in it, and a memory version is an immutable snapshot of that document recorded at a mutation.